Requests billed to a customer fail for a stretch of time while you change which of their Claude organizations pays. The refusals start at the unlink. The approval alone doesn't end them; they continue until you exchange the code from an approval for the new organization. Unlinking while nobody is available to approve lengthens that gap, so wait until someone with the Admin or Billing role in the new organization is ready. This is part of the organization move in Linked billing, under the Claude Platform OAuth beta.